Priya runs a small online shop that sells ceramics, and she has noticed that fewer visitors seem to finish buying than she would expect. She wonders whether she could ask Claude about what happens on her store, working from the store's real records of visits, errors and completed purchases.

The Noibu plugin, listed in the Claude plugin marketplace, is made for this kind of case. It is built for ecommerce, and it connects Claude directly to a store's data through Noibu. Three kinds of data are named in its listing: session data, error data and conversion data. For Priya, those three match her question about visits, faults and sales. The connection runs through Noibu, so Noibu is the link between Claude and her store's session, error and conversion data.